After migration, a client no longer scans responses for `tool_use` blocks or builds `tool_result` messages inside a request loop. The sandbox runs built-in tools on its own, which leaves your code responsible only for tools you defined. Those still get a JSON Schema declaration, but the signal to run one now comes from the session's event stream. In Claude Managed Agents (beta), that signal is the `agent.custom_tool_use` event.